When a developer already knows which subagent should handle a job in a Claude Agent SDK application, the prompt can say so. Writing "Use the code-reviewer agent to check the authentication module" asks for the subagent named `code-reviewer`, a separate agent instance, to take on the authentication check. Putting the agent's name in the prompt this way is called explicit invocation.